An engineer at an online furniture shop has a Claude agent updating product listings through a browser. Whenever the long conversation gets replaced by a written summary, he wants the agent to keep a view of the page it was just working on.

The setting for this is `pause_after_compaction`, part of server-side compaction (beta) on the Claude API. Compaction means that the API summarizes the conversation automatically when input tokens pass a trigger threshold. Setting `pause_after_compaction` lets the developer attach the most recent messages, screenshots included, across compaction events.

Anthropic's article "Best practices for computer and browser use with Claude" (May 13, 2026) explains the division of labor. The summary preserves what happened, what the user asked for, what is complete and where to resume. A few recent screenshots kept alongside it let the agent see what it is currently looking at.